**Retrying Attest after the hidden-comment message**

Retrying **Attest** is unsafe once claude.ai's Security posture page has said that it no longer shows the attestation's comment for your organization. The page can refuse again: reloading does not end the refusal, and it can reach every member who can attest, including an Owner. In some cases the page lets the save through, and that save can delete the comment without displaying it first. Contact your Anthropic account team.